Creating, changing or deleting records, taking actions and posting messages are all outside what Claude can do once it is linked to a field service company's service knowledge workspace through this connector. Access is limited to reading. That restriction belongs to the Motherboard connector, which its listing in Claude's marketplace describes as "strictly read-only."